**My understanding is that once the Slack plugin loads in Claude Code, I don't have to wire up the server by hand and just sign in to Slack. Is that right?**

Yes. When the Slack plugin, listed in Anthropic's knowledge-work-plugins repository, loads in Claude Code, the Slack MCP server is configured automatically. The step left to you is signing in: you are prompted to authenticate into your Slack workspace via OAuth. This assumes your workspace administrator has already approved MCP integration, which the plugin requires.